**Q: I own our GitHub organization (Enterprise Cloud, EMU). Developers say repos are missing in Claude. What can I check from my side?**

As an organization owner on GitHub Enterprise Cloud with Enterprise Managed Users (EMU), open your GitHub organization and go to Settings > Third-party Access > GitHub Apps, then look at the Claude app. Confirm two things there: that the app has access to the repositories your developers need, and that it has no pending permission requests.

Your developers have their own part to get right. In an EMU setup, each of them should connect GitHub to Claude while signed in with their managed account and with an active single sign-on (SSO) session.